Connector calls in Claude Desktop changed in v18.35363.2 (2026-12-04) for third-party deployments. After a connector renamed its tools, your next message usually picked up the new names. The release described this as the usual outcome, so it was not promised for every rename.